**Q: What format describes a tool's input in the Claude beta Messages API, and which JSON Schema version is it?**

`BetaResponseToolInputSchema` is a JSON schema, draft 2020-12, for a tool's input. It defines the shape of the `input` that your tool accepts, which is also the shape of the `input` that the model will produce. The object has `type: "object"`, an optional `properties` map and an optional `required` array of strings; `properties` and `required` may also be `null`. Here is an example for a tool that takes one city name:

```json
{
  "type": "object",
  "properties": {"city": {"type": "string"}},
  "required": ["city"]
}
```

Of the three fields, only `type` is not marked optional, and its value is always `"object"`.